**The "Staked Asset" clearing account**

"Staked Asset" is the dedicated clearing account that the tres-erp-rule-suggestions skill, part of the TRES Finance plugin, recommends for lending activity. A clearing rule sets a transaction's income and expense accounts to the same account. The skill says LENDING LOCKUP/RETURN tags should get this separate account and should not be lumped with SWAP/BRIDGE, because the separation gives visibility into assets deployed in lending protocols.